`APIStatusError` is the type that the Claude API Python SDK raises for every error event, meaning an error that the API sends inside a stream that has already started. Other SDK languages each have one equivalent type:

| Language | Type |
|---|---|
| TypeScript | `APIError` |
| C# | `AnthropicSseException` |
| Java | `SseException` |
| PHP | `APIStatusException` |
| Go | `*anthropic.Error` |
| Rust | `StreamError::Event` |

These names apply to the latest SDK versions. The type is the same whichever error the event describes.